**Two checks before relying on a feature with a given Claude model**

Confirming that a feature will work takes two lookups when Claude is called through Google Cloud. The first asks whether the offering has the feature at all; the supported and unsupported lists settle this, and an Anthropic account representative handles anything found on neither. The second asks whether the chosen model supports it, since a feature being listed says nothing about which models do. For developers on Claude Models on Google Cloud (Anthropic managed), that second answer is in the Availability section of the feature's own page.